**`nested: inherit` on a Claude Approvals organization rule**

Setting `nested: inherit` on a rule in a Claude Approvals organization policy keeps that rule in force when a GitHub repository adds its own rule. Without it, a rule added to the repository's policy can replace the organization's rules, even stricter ones. Order matters: make the change in the organization policy before adding the repository rule. The setting also has a wide reach, because `inherit` affects every repository that the organization rule matches.